When a new plugin shows up in a marketplace that a Claude Team or Enterprise organization already uses, it starts with an availability chosen for the whole marketplace, so an Owner doesn't have to decide plugin by plugin. Any plugin given its own availability setting keeps that setting. Anthropic's directory allows just two values at this level, **Not available** (hidden from members) or **Available to install** (listed for members to install). The control is **Default access** on the marketplace's page, reached through **Marketplaces** in **Organization settings**.